Handling "always allow" suggestions and applying permission updates from a hook became possible in Claude Code on November 26, 2025. Version 2.0.54 gave both abilities to one hook type, the one that uses custom logic to approve or deny requests for tool permissions. That hook is named PermissionRequest.